**What to ask a cloud administrator for**

To pull Claude token and spend reports on a cloud platform, a reporting job needs IAM access there, not an Admin API key. For Claude Models on Google Cloud (Anthropic managed), ask for `costAnalytics.list` to read `/cost` and `usageAnalytics.list` to read `/usage`, then call the organization-level base URL with Google Cloud credentials. For Claude Platform on AWS, ask for the `ListAccountUsage` and `ListAccountCost` actions and use its base URL and authentication. These grants open the two endpoints of the beta Usage and Cost Analytics API.